A forum post catches Dmitri's eye: one command, it promises, will let Claude Code pull in web pages and feeds for his freelance research projects. He has never heard of the author and is about to paste the line into his terminal.

The command adds an MCP server, a component that uses the Model Context Protocol to give Claude Code access to tools, databases and APIs. The rule for Claude Code is to verify that you trust each server before connecting it. The specific danger here is prompt injection: servers that fetch external content can expose you to that risk, and fetching outside content is exactly what this server does. Dmitri should hold off on running `claude mcp add` until he has established that he trusts the server. He can also browse the Anthropic Directory at claude.ai/directory, which lists reviewed connectors whose remote servers can be added to Claude Code with the same command.